**An explicit request can bring up the simulator**

A prompt such as "run the app in the iOS Simulator and tap through the signup flow" leaves little doubt that the app should be launched and exercised. Wording of this kind matters because Claude sometimes may not recognize that running or testing was the aim. Spelling out the goal is one of the checks to make when the iOS Simulator pane, the public beta live device view in Claude Code Desktop on macOS, fails to open.